The delivery health objects of a Claude API telemetry destination, `BetaTelemetryDestinationDeliveryHealth` and `BetaTelemetryDestinationSignalDeliveryHealth`, record the most recent delivery results. In the beta Telemetry Destinations endpoints, their fields are not reset when the destination's configuration or state changes. The reverse also holds for the timestamp: when these fields change, the destination's `updated_at` stays the same.